**`GET /rest/api/3/attachment/content/{id}` and related endpoints**

`GET /rest/api/3/attachment/content/{id}` downloads the raw bytes of a Jira Cloud attachment. It responds with a 303 redirect, so curl has to be run with `-L`. The jira-api skill in Anthropic's claude-tag-plugins repository lists three neighbors. `GET/DELETE /rest/api/3/attachment/{id}` reads an attachment's metadata or deletes it. `GET /rest/api/3/attachment/thumbnail/{id}` returns a thumbnail, for images only. `GET /rest/api/3/attachment/meta` reports the global attachment settings, namely max size and whether attachments are enabled.

```bash
curl -L -u email:api_token "${JIRA_BASE}/rest/api/3/attachment/content/{id}"
```